Seeing HTTP 429 with `rate_limit_error` from the Compliance API is not proof that your organization used up a request budget. One response has that status and type while neither the shared per-minute limit nor any other budget is the cause. To recognize it, read `error.details.error_code` in the JSON body. The value `transcript_read_server_busy` identifies the "Server busy reading large transcripts" error, which is not a rate limit and not a limit on your organization. It can come back when you request a page of a very large local session, meaning a session run on a user's machine.